The `plugins` option in the Agent SDK is the counterpart of Claude Code's `--plugin-dir` flag. On the command line, that flag loads a plugin for one session only and does not install it, as in `claude --plugin-dir ./my-plugin`. Code that starts a session through the Agent SDK sets `plugins` to get the equivalent behavior.